**Spawning a Claude Code teammate from a role you already defined**

If you have already written a role such as `code-reviewer` as a Claude Code subagent, you can reuse it in an agent team. Mention that subagent type by name while asking Claude to spawn a teammate, and portions of the existing definition are applied to the new teammate. The display mode determines the scopes and the portions that apply, so expect partial reuse. This is how a subagent definition becomes an agent team teammate.